**Putting another name on Claude subscription invoices**

Sometimes the name attached to a card is not the name a subscriber wants on an invoice. For a Claude Pro, Max, or Ultra plan bought on the web, this is set while the payment method is being added or updated in Settings > Billing. Paid invoices stay as they were issued, so it helps to make the change before the next charge. The option to check is labeled "Use a different name on invoices".